**Q: Our UI5 app leans on globals all over the place, and it still uses some controls that are deprecated. Which commands in the UI5 Modernization plugin deal with those?**

Three skills in the UI5 Modernization plugin for SAPUI5 and OpenUI5 apps cover these two problems. Global namespace elimination is handled by `/fix-js-globals` and `/fix-xml-globals`. Deprecated control replacement is handled by `/fix-deprecated-controls`.

```
/fix-js-globals
/fix-xml-globals
/fix-deprecated-controls
```

All three belong to the plugin's set of 19 specialized fix skills, which target specific UI5 linter rule categories. Like the others, they use the UI5 linter both to detect issues and to verify the result.